A 403 status on a Claude Tag Bundle credential deletion does not by itself say which specific error occurred. The `error.details.error_code` field in the body can hold `organization_level_scoped_api_key_required`, `compliance_configuration_restricted`, `claude_tag_writes_not_enabled`, `claude_tag_credentials_not_enabled` or `api_key_scope_missing`. Those five values make up the endpoint-specific HTTP 403 codes of Delete Bundle Credential, a beta endpoint in the Claude API's organization Claude Tag API.